A cautious Windows administrator has read Microsoft's warning that "deleting individual manifest files can cause all add-ins to stop loading" and wonders whether it covers every cleanup. The `debug` command of Anthropic's claude-for-msft-365-install plugin says it concerns one cache: the one for add-ins centrally deployed through Admin Center on Windows, at `%LOCALAPPDATA%\Microsoft\Office\16.0\Wef\<guid>\…`. Files there are stored under opaque hashes, not by add-in ID, so precise deletion is hard. Sideloaded (locally installed) entries are separate, and the command calls deleting those by ID safe.

The plugin's `clear-addin-cache` scripts deliberately leave the central cache alone. For a stale centrally deployed update, the command prefers waiting out the service TTL (up to 72 hours) or redeploying with a fresh `<Id>` over hand-deleting. Wiping the Windows `Wef` folder also destroys the Claude for Office add-in's chat history.